**Reference: MCPJam Connector Tools That Create, Remove and Connect**

MCPJam, available in the Claude marketplace, connects Claude to MCPJam projects so that users can test and improve MCP (Model Context Protocol) servers, manage evaluation suites and look into test results. Its tool names begin with a verb, and grouping them by that verb shows what Claude can act on. The groups below cover part of the tool set.

**Create.** Tools for project setup include `create_project`, `create_project_server` and `create_client`. Evaluation material comes from `create_eval_suite`, `create_eval_case` and `create_eval_cases`. Goals, swarms and personas, which are further kinds of MCPJam object, have `create_goal`, `create_swarm` and `create_persona`.

**Delete and archive.** The removal verb differs by object. Evaluation suites and cases use delete, in `delete_eval_suite` and `delete_eval_case`. Goals and swarms have archive tools, `archive_goal` and `archive_swarm`.

**Connect, call and check.** Three tools in this group are `connect_project_server`, `call_server_tool` and `check_host_compatibility`.

**Cancel.** For a project server connection there is `cancel_project_server_connection`, and for a goal run there is `cancel_goal_run`. Two cancel tools concern insights: `cancel_swarm_run_insights` and `cancel_study_insights`.

Read by object instead of by verb, a project server has create, connect and cancel-connection tools. A goal has create, archive and cancel-run tools, while a swarm has create, archive and cancel-run-insights tools.